Six Claude plans, Free, Pro, Max, Ultra, Team and Enterprise, include the ability to open work tools and use them within a conversation, on mobile, web and desktop alike. Claude Cowork has it as well. Anthropic stated this availability in its post dated January 26, 2026 about the feature, which it calls interactive connectors, or MCP Apps.